**Before I pitch this to my team: what's the catch in letting Anthropic host the loop that our Claude Agent SDK app runs today?**

The catch is that several conveniences the Agent SDK handled for you have to be rebuilt in your own code. In Claude Managed Agents (beta), Anthropic's infrastructure runs the agent loop, and four SDK features become your client's job in exchange:

- plan mode
- output styles and slash commands
- `PreToolUse` and `PostToolUse` hooks
- the turn limit, `max_turns` in Python or `maxTurns` in TypeScript

Each one has a replacement pattern, such as a separate planning session for plan mode or a turn counter in your client for `max_turns`. Find where your app depends on these four and budget engineering time for them in the migration estimate.